After one session with a piano student's practice-planning agent, later plans kept treating the student as a beginner. The developer suspects that the session saved a bad note to memory and wants to see exactly what it altered.

On Claude Managed Agents (beta, on the Claude API and Claude Platform on AWS), a Developer or Admin opens that session in the Claude Console's session viewer and picks the Resources tab of the Inspector side panel. The tab shows mounted files, repositories, and memory stores at their container paths. For memory stores it includes the memories in each one and the changes this session made to them, which is where the bad note would appear. The tab also lists files the agent wrote to `/mnt/session/outputs`, such as a finished practice plan, and the skills attached to the session's agents.